A rule that needs to read a system prompt, or to examine the raw bytes of a file or an image, can't get that material from the prompt and tool call checks of Inference hooks. A Claude Enterprise organization's AI security server, which returns the allow or deny verdict, works with other content in those checks: the text of messages, tool calls, tool results, and text extracted from attachments. The payloads that carry this content are called prompt frames and tool call frames.